Multiple AI agents can solve a problem, reach a decision or validate a piece of work by discussing it together. If the discussion takes place in a conversation thread that all of the agents share and participate in, the arrangement is called group chat orchestration. Anthropic's "Building Effective AI Agents" guide counts it as one way to implement a collaborative multi-agent system, meaning one whose agents communicate directly without central control.